**Briefing: the action-creator skill and the demo that contains it**

**What it is.** The action-creator skill is part of the Email Agent Demo in Anthropic's claude-agent-sdk-demos repository on GitHub. Its definition is the file `email-agent/agent/.claude/skills/action-creator/SKILL.md`. The skill produces action templates, written in TypeScript and specific to one user, that perform email operations when the user clicks them in the chat interface.

**What it is for.** The skill names four occasions for use. A user may want reusable actions for a workflow of their own, such as regular payment reminders to ACME Corp. They may want one-click operations for vendors or customers. They may have repetitive email chores to automate with their own context, such as archiving newsletters from TechCrunch or Morning Brew. Or they may be building personalized email management tools around their business processes.

**Which tools it allows.** The frontmatter, which is the metadata header of the skill file, lists the allowed tools as Write, Edit, Read and Glob.

**Where it runs.** The host application is a demonstration email client powered by Claude and the Claude Code SDK. Anthropic's README says that it "is intended for local development only and should NOT be deployed to production or used at scale." Its security warning restricts the application to running locally on a personal machine and gives the reasons: email credentials are stored in plain text environment variables, there is no authentication or multi-user support, and it is not designed for production security standards.